**Q: Since MCP events carry a cursor, I'm guaranteed to get everything I missed after reconnecting, aren't I?**

Not guaranteed. In the Model Context Protocol Events extension from SEP-3415 (created 2026-10-05, for protocol revision `2026-07-28` and later), the cursor does let a client resume after a disconnect, but replay is optional and decided per event type. Some types may therefore not replay what happened while you were away. The signal to look for is `truncated: true`, which tells the client that events were skipped. The cursor itself is opaque and defined by the server, so your client should use it for resuming without trying to interpret its contents.